**When Claude loses access to a connected service**

A service you linked to Claude earlier, such as an issue tracker or a document app, may stop being reachable by Claude later on. The fix is a fresh sign-in. Find the row for that connector, Claude's link to the service, and check its label. In this situation the row offers a control that you select before signing in once more, and it is labeled **Reconnect**.